Technicians at an aquarium maintenance service want a "Why?" button beside each restocking suggestion, showing how the assistant got from filter counts to its advice. The developer, working in Python with `claude-opus-5-6`, needs readable reasoning to put behind that button.

The `thinking` parameter of the Claude API handles this through two keys. `"type": "adaptive"` selects adaptive thinking. `"display": "summarized"` gives the thinking blocks (content blocks whose type is `"thinking"`) text that the program can read from `block.thinking`.

```python
response = client.messages.create(
    model="claude-opus-5-6",
    max_tokens=16000,
    thinking={"type": "adaptive", "display": "summarized"},
    tools=[get_record],
    messages=messages,
)
why = [
    block.thinking
    for block in response.content
    if block.type == "thinking" and block.thinking
]
```

In this code `get_record` is the service's lookup tool. The list can be empty, since `claude-opus-5-6` may skip thinking for an obvious step, so the button should hide in that case.